**I added one external server to `mcpServers`. Are the MCP servers in the tunnel's own namespace still allowed?**

Not unless you list them. In the Claude Enterprise MCP tunnel Helm chart, a default rule allows pods in the release's namespace, and the first `mcpServers` entry ends that rule. With the chart's egress policy on, list all of your MCP servers, same-namespace ones included, by labels or by CIDR:

```yaml
networkPolicy:
  egress:
    enabled: true
    mcpServers:
      - {labels: {app: docs-mcp}, namespace: docs, port: 8080}
      - {cidr: 10.0.12.7/32, port: 9000}
```

A forward proxy also has to be allowed under this policy. If you don't use the chart's egress policy, omit `networkPolicy` entirely.